Hassan looks after deployment scripts on his workstation. He's happy for Claude to work in that folder, but he doesn't want it running commands and editing files there without asking.

In Projects in Claude Code, a public beta on Pro, Max, Ultra, Team, and Enterprise plans, a task's thread that runs on your computer through Remote Control uses auto mode, which acts without asking each time. To pick another mode, Hassan writes a settings file that sets `disableAutoMode` to `"disable"` and passes it with `--settings` when he connects the folder (Claude Code v2.1.302 or later):

```bash
claude remote-control --settings my-settings.json
```

With auto mode disabled this way, `permissions.defaultMode` can choose a different mode, such as `default`, `plan`, or `dontAsk`. He can set it in the same file or in that computer's settings. Any permission prompt the thread raises waits for his answer inside the thread.